**Optional headers when fetching a session resource**

A request for a single Managed Agents session resource can carry a version string, a list of beta values and a workspace ID string as headers. None of the three is marked as required. Their names are `anthropic-version`, `anthropic-beta` (typed as an array of `AnthropicBeta`) and `anthropic-workspace-id`, in that order. This header set belongs to Get Session Resource, a beta endpoint of the Claude API.